**Runbook: clearing a retired Slack channel's Claude Tag data (Python)**

*Use when:* a Slack channel that used Claude is being retired, or nobody needs its Claude Tag sessions or memory anymore.

*Scope:* this procedure deletes data from Claude Tag only. Slack keeps the channel and its messages unchanged and unarchived.

*Access:* the Claude Tag API is in beta (header `experimental-claude-tag-2026-10-21`) and limited to Claude Enterprise organizations. Put an Enterprise Admin API key in `ANTHROPIC_API_KEY`. An organization owner can make the same removal in claude.ai.

1. Find the channel's ID, which begins with `slch_`, and set its `enabled` setting to `false`. With a restricted compliance configuration, such as zero data retention, the setting can't be changed, so only find the ID.
2. Check what the channel inherits from its Slack workspace. Stop and keep the channel if Claude must stay off and the inherited value is on. This check isn't enough for a channel shared across an Enterprise Grid.
3. Open the channel in claude.ai and review its configuration.
4. Export every transcript that you must keep. Transcripts name the channel by its agent ID. Removal deletes sessions and their transcripts, running sessions included, although some restarted or expired sessions and their transcripts can remain.
5. Send the delete request. It can't be undone.

```python
client = anthropic.Anthropic()

deleted = client.beta.organization.claude_tag.slack_channels.delete(
    "slch_011CZkZmRt4vNq8sHbYw2KdX"
)

print(deleted.slack_channel_id)
```

*Expected result:* an object whose `type` is `slack_channel_deleted`, with the `slch_` ID in both `slack_channel_id` and `id`.